**Wording an error message when a customer's account can't pay**

If your product shows customers why a request failed, avoid claiming that they ran out of credit or that they hit a limit, because the Claude API's 402 response doesn't tell you which happened. That status can come back when nothing on the billed organization's account can pay for a request charged through Linked billing (beta, Claude Platform OAuth). The case is described under the error name `linked_organization_spend_limit_reached`.